Thinking blocks produced by Claude Haiku 5.5 are tied to an account: they work only in the account that generated them or in an account linked to that one. This is a change from Claude Haiku 4.5. It affects applications that store conversations and replay them through a different account. Those applications should replay each stored conversation through the account that produced it.